`client.beta().sessions().delete(...)` deletes a Claude Managed Agents session in the Anthropic Java SDK. Its argument is the ID of the session, available as `session.id()` on the object that `client.beta().sessions().create(...)` returned. Like session creation, the method is reached through the SDK's beta namespace, `client.beta()`.

```java
client.beta().sessions().delete(session.id());
```